**Resumable Messages and the single assistant turn**

Resumable Messages lets one assistant turn on the Claude API extend over several requests. The feature is in beta. When a response stops before Claude is done, the API can pause the turn and issue a resumption token, a value that ties the next request to the paused work. The application returns that token, and Claude carries on from the stopping point. The developer receives the remainder of the original response and not a second attempt at it.